**Q: Fastest way to try out a Claude Code plugin?**

Open a Claude Code terminal session and run this command:

```
/plugin
```

Go to the **Discover** tab and install a plugin from the list. That tab shows the plugins offered by your marketplaces, which are the catalogs that list plugins and where to fetch each one. Claude Code adds Anthropic's official marketplace the first time you start an interactive terminal session, unless a managed policy blocks it, so **Discover** normally has plugins to pick from right away. Keep in mind that an enabled plugin becomes part of every session and runs its components as you, so look over what it contains before installing.